**Streaming test got a refusal, and the fallback model was never called. Bug?**

*Anthropic TypeScript SDK, refusal-fallback middleware registered, request sent through `client.beta.messages` with streaming on. A fallback model was still unused. I'm about to file an issue.*

That result is expected, so there is nothing to file. The refusal-fallback middleware is the SDK's built-in hook that resends a declined request to a fallback model. On a streaming request, it can return the refusal to your code without sending the request again, even when a fallback model remains.

Treat a refusal as a possible outcome of any streamed call. Your streaming code should check for `stop_reason: "refusal"` and decide what to show or do in that case, whether or not the middleware is registered.